**Am I right that `PROBE_DOMAIN` is normally just `zoom.us`?**

Yes. In the probe-sdk skill reference of the partner-built Zoom plugin (GitHub repository anthropics/knowledge-work-plugins), `PROBE_DOMAIN` is the domain target for the diagnostic probes that Zoom's Probe SDK runs. The reference gives its value as "Usually `zoom.us` or your approved diagnostic domain", so the common setting in a `.env` file looks like this:

```bash
PROBE_DOMAIN=zoom.us
```

An approved diagnostic domain of your own is the stated alternative. The key is optional and is an app-level convention, so the SDK itself does not require it to be set.